Rewriting the system prompt on the fifth turn, dropping a tool definition partway through, or editing an earlier message all alter a Claude Messages API conversation that was already sent. An application should avoid such changes and leave `system`, `tools` and the sent messages as they were until the conversation ends. Otherwise a 400 error is possible when the request returns `thinking` blocks to a model with preserved thinking.